**Where to set admin rights, connectors, and model access for a role**

Someone editing a Claude Enterprise custom role may look among the capability toggles for billing access, a Slack connector rule, or the models that members can use, and not find them. Those three areas are configured elsewhere in the same role editor. Model access belongs to the Models tab, connector settings to the Connectors tab, and admin permissions to the Permissions tab. Custom roles themselves are managed under Organization settings > Roles.